**"not available through this server"**

"not available through this server" is the refusal that a tool of the Claude Managed Agents TypeScript MCP server (anthropics/claude-quickstarts, `managed-agents/mcp-server-typescript`) gives for an agent outside its allowlist. It means that the agent is not in `ALLOWED_AGENT_IDS`, the setting that names the agents a caller may reach. For a tool that takes a `session_id`, it means that the session's agent is not on the list. The message is the same if the ID doesn't exist.